**Meeting ID and UUID in the Zoom REST API**

A Meeting ID is the numeric identifier of a Zoom meeting. It can be reused for recurring meetings and expires 30 days after its last use. A UUID, by contrast, identifies one specific instance of a meeting. It never expires, and one is generated per occurrence of a recurring meeting. These definitions come from the API Architecture reference in the Zoom Plugin for Claude.